**Why unchanged project files get re-cached in Claude Code**

Project context such as CLAUDE.md is cached together with the conversation, so its cache can be rebuilt although no file was edited. This happens when Claude Code swaps the message history for a summary, which invalidates the conversation layer and reloads project context from disk. The system prompt can escape the rebuild: a current prompt is still served from the prompt cache. An outdated one, as after a resume, is replaced with the current prompt and cached again one time. The operation behind all this is compaction, run by `/compact` or triggered automatically.